**Set-and-forget environment keys?**

*I figured the `sk-ant-oat01-...` key for our own workers stays valid until someone revokes it. We run a self-hosted Claude Managed Agents server. Anything to put on the calendar?*

Yes, that key has a fixed life. An environment key created by `cma-server-admin bootstrap`, the one that workers read as `ANTHROPIC_ENVIRONMENT_KEY`, stops working after 365 days. Replace it before then.

The date to schedule around is on the last line of the bootstrap output, next to the key's ID:

```text
# key id: 'etok_...'  expires: '...'
```

The command displays the key a single time. Put three things in your secret manager right away: the key itself, its `etok_...` ID, and its expiry.